**Q: I tried reading a tool call's arguments as an object in my Compliance API export, and it's a string. What does a `tool_use` block actually hold?**

In chat messages from the Claude Compliance API's Get chat messages endpoint, a `tool_use` block is a tool invocation requested by the assistant. Its `input` holds the arguments as a JSON-encoded string, so decode it first. The string may be shortened, which the block's `truncated` field indicates.

The block also gives `name`, the tool invoked, and `id`, such as `toolu_01AbC...`, which can be null. When applicable, `integration_name` names the integration providing the tool, and `mcp_server_url` gives the base URL of the MCP server providing it. That URL contains only the scheme, host and path. Both fields can be null.